**`compaction.triggers`**

`compaction.triggers` is a setting of the self-hosted Claude Managed Agents server, keyed by model ID. For each model, it gives the context size in tokens at which a turn compacts its history. By default, the trigger is about 90% of each model's context window. The smallest accepted value is `50000`, and every model listed must support compaction. The setting has no environment variable and goes only in the settings file: `compose.config.yaml` on Docker Compose, or the `server.config` chart value on Kubernetes.